**Q: To keep the test fair, shouldn't I hold the old prompt constant while comparing Claude models?**

Hold a prompt constant, yes, but an audited one. A dated prompt is not neutral ground, because newer Claude models follow legacy scaffolding more literally than the older models it was written for. Judged under such a prompt, a model swap can rank the models in the wrong order and can even add cost. In the harder arm of one measured migration, which used a heavily dated, extended prompt, the upgrade alone barely moved accuracy. Run the `prompt-audit` procedure first, check request parameters against the current API surface, and then freeze that cleaned prompt for your comparison.